`display`, `betas` and a check for text are the three pieces of showing progress updates, Claude's short notes between tool calls, on the Messages API. Set `display` to `"updates"` in the `thinking` parameter, send the `thinking-display-updates-2026-08-18` beta, and show every thinking block that has text. With the Anthropic Python SDK and `claude-opus-5-5`, where `tools` and `messages` hold the app's tool definitions and conversation:

```python
client = anthropic.Anthropic()

response = client.beta.messages.create(
    model="claude-opus-5-5",
    max_tokens=16000,
    thinking={"type": "adaptive", "display": "updates"},
    betas=["thinking-display-updates-2026-08-18"],
    tools=tools,
    messages=messages,
)

for block in response.content:
    match block.type:
        case "thinking" if block.thinking:
            print(f"Update: {block.thinking}")
```